A `404` on an attempt to read a project's tags through the Claude Admin API calls for two checks. First, confirm that the request carried `anthropic-beta: ce-project-tags-2026-10-09`. Second, confirm that the organization has access to project tags, a beta for eligible Claude Enterprise organizations. Failing either condition produces that status code from the Get Project Tags endpoint.